To archive a workspace on Claude Platform on AWS, a caller sends `POST /v1/organizations/workspaces/{id}/archive` and must hold the IAM action `aws-external-anthropic:ArchiveWorkspace`. Editing it with `POST /v1/organizations/workspaces/{id}` takes `UpdateWorkspace`, and reading it with `GET` on that path takes `GetWorkspace`. At `/v1/organizations/workspaces` itself, `POST` requires `CreateWorkspace` and `GET` requires `ListWorkspaces`. Workspace administration is organization-scoped control-plane work, so it shows up in CloudTrail as Management events.